`bot_id` and `bot_name` are inputs of the Claude Code GitHub Action that default to Claude's bot credentials. Because of them, the action doesn't need to fetch user information from the API, which resolves the "403 Resource not accessible by integration" error. With the default claude[bot], neither input has to be set. A custom bot needs both: `bot_id` is the bot's GitHub user ID and `bot_name` is its username.

```yaml
- uses: anthropics/claude-code-action@v1
  with:
    anthropic_api_key: ${{ secrets.ANTHROPIC_API_KEY }}
    bot_id: "12345678" # Your bot's GitHub user ID
    bot_name: "my-bot" # Your bot's username
```